A logistics company is opening a second support office, and its IT administrator wants a tool that sets up a new geographic grouping in Zoom Contact Center, places the new staff in it, and then shows who ended up there.

Zoom Contact Center has region APIs for this, split across two classic OAuth scopes (named permissions an app requests), as listed in the `classic-scopes.md` reference of the Zoom plugin for Claude. The scope `contact_center_region:write:admin` ("Manage all contact center region information") covers Create a region, Update a region, Delete a region and Assign users to a region. The scope `contact_center_region:read:admin` ("View all contact center region information") covers Get a region, List regions and List a region's users. The administrator's tool would call Create a region and Assign users to a region under the write scope, then List a region's users under the read scope, so it requests both.